**Zoom Meeting SDK on Android: what signs of API change does the Zoom plugin say to look out for?**

It names two, under the heading "Drift Signals to Watch" in its Android Reference Map. The Zoom plugin is a partner-built Claude plugin for Zoom integrations in Anthropic's knowledge-work-plugins GitHub repository.

The first signal is newly added interfaces, specifically `AI Companion`, `smart summary` and `avatar` interfaces. The second concerns older names, which the map words as "Legacy helper names retained with new parallel interfaces." In that case the legacy helper name stays in the SDK while a newer parallel interface exists alongside it, so finding a familiar helper name does not rule out a newer interface.